**Do I have to write GRANT statements by hand after each migration of self-hosted Claude Managed Agents? Our servers connect as `app_runtime`, and a separate role runs `migrate`.**

The migration can do it for you. With `store.backend: postgres`, set `store.migrate_grant_to` (`CMA_STORE__MIGRATE_GRANT_TO`) to the database role that your servers use. Each migration then grants that role the privileges it needs.

```yaml
store:
  backend: postgres
  migrate_grant_to: app_runtime
```

The setting has no default, and it is meant for the case where a role other than the servers' own runs the `migrate` command. Kubernetes deployments configure this elsewhere: set `migrate.grantTo` in the Helm chart instead.